**New to this. I added an MCP server to a live session with `sessions.update()`, then started a second session from the same agent, and the server wasn't there. Is that a bug?**

That's the intended behavior. In Claude Managed Agents (beta), changing `agent.tools` or `agent.mcp_servers` through `sessions.update()` is a session-local override. It affects the session you updated, creates no new version of the agent, and never propagates back to the agent object. Your second session read its configuration from the stored agent, which still lacks the server.

To make the server part of the agent itself, update the agent with `POST /v1/agents/{id}`. To add it for a single new session, pass `mcp_servers` and `tools` in the `agent_with_overrides` form when you create that session.